To check on leads, pipeline and results, or to find out which items are waiting for review, a user can ask Claude, which is able to read the relevant account. Listing, pausing or deleting existing workflows is also within Claude's reach. The account in question is the user's account with Revnu, an AI growth agent, and this access comes from the Revnu connector in the Claude marketplace.